An operations manager at a ticketing company sees a timeout message on her trace export, although the team fixed the collector yesterday and spans appear to be flowing. She asks whether the export is still broken.

The message comes from `delivery_health.traces` on `anthropic_beta_telemetry_destination`, the OpenTelemetry destination resource in the public beta Anthropic Terraform provider. `last_error` describes the most recent failed delivery and `last_error_at` gives its time. The two always change together, and a later successful delivery doesn't clear them, so an old failure stays visible after recovery.

She gets her answer by comparing two times. `last_success_at` is the time of the most recent successful delivery. If `last_success_at` is later than `last_error_at`, a delivery has succeeded since the failure that the message describes.